NDAs arrive throughout the day, and Claude Cowork can screen the new ones before work starts. Every weekday at 9:00 AM, for example, it can run the /review contract skill on files added to NDAs/Intake since the last run. Cleared paper goes to DocuSign and moves to NDAs/Processed, while the executed copy follows your existing DocuSign envelope settings. Agreements with exceptions get a triage card in NDAs/Exceptions and a Slack post to #legal-nda-review for counsel. This automation is a scheduled task, created by asking Claude or by opening Scheduled in the sidebar.